Storage keeps climbing for a ski-rental shop's booking assistant. Looking into the folder, the developer finds notes about gear requests from several winters back that nothing has opened since.

These are files from the memory tool on Claude Platform, through which Claude creates, reads, updates and deletes files under `/memories` that persist between sessions. The tool operates client-side, so the files sit in storage that the shop controls, and safeguards such as expiration are the application's job.

The recommended practice is to periodically delete memory files that haven't been accessed in a long time. Time since last access is the criterion, so a file that Claude opened last week stays even if it was written years ago. The developer chooses what counts as "a long time" for a seasonal business and runs the cleanup on a recurring schedule.